`CLAUDE_CODE_DISABLE_AUTH_REFRESH_LOCK` is an environment variable available in Claude Code v2.1.286 or later. It affects the commands configured as `gcpAuthRefresh` or `awsAuthRefresh`. Setting it to `1` makes a Claude Code process run its refresh command itself. The process no longer waits while a different process is running that command.

```bash
export CLAUDE_CODE_DISABLE_AUTH_REFRESH_LOCK=1
claude
```